**An agent finishes its task: what cleanup is left?**

When a long agent loop ends, its code has no call available to release the conversation that the Claude API was holding for it. The server removes that conversation by itself, at most 1 hour after it was last used. Looking inside it or enumerating such conversations is equally impossible, since no API exists for either action. These limits belong to message threads, the beta Messages API feature enabled with the `thread` parameter.